**Q: I seem to remember that the AWS Marketplace plugin for Claude has separate report tools for recommendations, comparisons and evaluation. Have I got that right?**

You have. Among the 11 tools that the AWS Marketplace plugin lists in the Claude marketplace, three have names ending in `_report`, one for each subject you mentioned:

- `get_aws_marketplace_recommendations_report`
- `get_aws_marketplace_comparisons_report`
- `get_aws_marketplace_evaluation_report`

When writing the names out, note that "recommendations" and "comparisons" are plural while "evaluation" is singular. All three start with the prefix `get_aws_marketplace_`.